A rejected request, answers that read like refusals, and a cache that was invalidated mid-task can all trace back to one setting on the Claude API. The rejection points to a token allowance beneath the documented minimum. Refusal-like output suggests an allowance that is extremely tight. The lost cache follows from changing the allowance after the task began, when it should have been fixed once in the opening request. That setting is the task budget, a beta feature offered on only some current models.